A sales research app marks a whole prospecting job as dead the moment one worker reports that it can't reach the CRM. Users then see results keep arriving for a job labelled as failed.

The job is a workflow run in Claude Managed Agents dynamic workflows (beta, header `managed-agents-2026-04-01`), and each worker is a thread with its own event stream. When something the session depends on fails, such as the model, an MCP server or credentials, the failure arrives as `session.error` on the failing thread's stream. That event doesn't end the run by itself.

The run ends over it only if the failure makes one of the run's threads fail and the workflow lets that end the run. The outcome is then `result.error.type` `program_error`. The app should record the `session.error` against its thread and take the job's outcome from `workflow_run.status_ended`.